**Q: I'm poking around the email-agent demo in anthropics/claude-agent-sdk-demos. When a user clicks one of those action buttons in the chat, is there a record of it anywhere?**

Yes. In the demo's v2 actions design, an action is a one-click operation that the chat agent offers as a button, and every execution of one is logged. The entries go to `.logs/actions/{date}.jsonl`, so the log files are named by date and use the JSONL format. The full location of that folder is `agent/custom_scripts/.logs/actions/`, alongside the `actions/` directory that holds the TypeScript templates.

The logs serve two purposes. They give you an audit trail of what ran, and they are where you look when debugging an action that misbehaved.